**The case where deleting a line really removes the key**

Dropping a nested key from a Claude Managed Agents resource file is usually unreliable: with `permission_policy`, for instance, the Anthropic CLI's `ant apply` (2.18.0 or later) can report no change and hold on to the previous setting. One kind of key follows the file faithfully. Take an entry out of `metadata`, for example in `vaults/team.yaml`, run the sync again, and the entry is removed from the resource.